One question picks the repair for content that precedes an async tool's late result, a `tool_result` sent after the call was first reported as running: does the content share a `user` message with the result? If it does, lift the message's `tool_result` blocks to the front. If it instead occupies a separate `user` message directly ahead, relocate it behind the results or remove it. These are the two fixes for the Claude Messages API error `` `tool_result` blocks must come before other content ``.